**Q: When I fetch a tunnel with `GET /v1/organizations/tunnels/{tunnel_id}`, what comes back? I want to know which fields I can read.**

Get Tunnel in Anthropic's Admin API returns a `BetaOrganizationTunnel` object for the MCP tunnel you asked for. An example 200 response has seven fields: `id`, `archived_at`, `created_at`, `display_name`, `domain`, `type` and `workspace_id`. So a single lookup by ID gives you, among other things, the tunnel's display name, its domain and a workspace ID.

Keep in mind that this beta endpoint, called with the `anthropic-beta: mcp-tunnels-2026-05-19` header, is deprecated. It will be removed after a migration window, and new integrations should use `/v1/tunnels` on the Claude API.